**Q: New to this plugin. Does the `siege` judge ever run code while writing the proof, or is it all reasoning on paper?**

It is told to run code. The DRAFT BRIEF of the `siege` skill, in the math-proof plugin for Claude Code, instructs the judge sub-agent that drafts `proof.md` to use python3 whenever a concrete computation would confirm or kill a step. The brief gives three examples: checking a candidate identity on examples, verifying a constant, and testing a claimed counterexample numerically. It sums up the instruction in three words: "Checking beats believing."